HIPAA-ready Enterprise plans are Anthropic's Claude Enterprise offering for healthcare configurations. They cover HIPAA compliance capabilities, healthcare configuration, and the availability of a Business Associate Agreement, abbreviated BAA. The BAA is an agreement between the organization and Anthropic: the organization requests it and then executes it with Anthropic, as a step that the organization itself initiates.